The AllTrails plugin for Claude provides five tools, which its Claude marketplace listing names in this order:

- `find_trails_near_location`
- `get_trail_weather_overview`
- `find_trails_within_bounds`
- `search_trails_by_name`
- `get_trail_details`

Two of the names begin with `find_`, two begin with `get_`, and one begins with `search_`. AllTrails is an outdoor exploration platform, and the plugin lets users find their next outdoor adventure with it directly in Claude.